`DELETE /v1/organizations/telemetry_destinations/{destination_id}` in the Claude API makes a permanent change. After the call, the telemetry destination, meaning the target that was receiving spans, can't be read, it can't be listed, and it can't be restored. Check that the `destination_id` in the path is the intended one before sending the request, because the deletion has no undo.